**Q: Some time after a database restore, I've put our normal workspace retention value back in the self-hosted Claude Managed Agents config. How do I apply it, and is it disruptive?**

On Docker Compose, applying it stops the sandboxes that are running. Work in the running release's Compose directory, in a terminal where `ANTHROPIC_API_KEY`, `ANTHROPIC_AUTH_TOKEN`, `ANTHROPIC_BASE_URL`, and `CMA_SANDBOX_WORKSPACE_KEEP` aren't set. Export `COMPOSE_FILE` there if you exported it for the stack, then run:

```
docker compose up --build -d
```

For Kubernetes, where the setting is `dispatcher.retentionDays`, go to the top directory of the running release's archive. Run `helm upgrade` for the sandbox chart using that release's values files.